Every month the maintainer of a wine-cellar cataloguing app pulls in small updates to the PHP library that talks to Claude, assuming this keeps the tasting-note feature on the newest API behavior. A colleague asks whether those updates really change which revision of the API answers.

They do not, as long as the major version stays the same. In the Anthropic PHP SDK, the Claude API version, a dated identifier such as `2026-10-21`, is whatever was current when the SDK's major version was released. Moving forward means upgrading `anthropic-ai/sdk` to a new major version. An app still on a release before 1.0.0 reaches `2026-10-21` by upgrading to 1.0.0, the first release on that API version. Anthropic's guide "Migrating to API version 2026-10-21" explains how to carry out the upgrade.